**I maintain an MCP client library whose tool-calling method returns `CallToolResult`. Supporting tasks means a breaking API change for my users, doesn't it?**

It doesn't have to. SEP-2663 (created 2026-04-27), which defines the MCP Tasks extension, advises that existing code with a fixed return shape can keep its public contract. When the server answers `tools/call` with a task handle, your library can run the polling flow internally and hand the caller only the final, completed result, still as `CallToolResult`.

For applications that can make use of the task lifecycle, new implementation surfaces MAY expose it directly. That is optional and can sit beside your existing method. SEP-2663 reflects the design as accepted, and the current MCP specification is the authority.